A ski resort's booking assistant runs on Claude from December to April. When the season ends, the resort's IT manager wants the assistant's key switched off over the summer, but she needs the same key working again next winter.

The Claude API has a pair of endpoints for this reversible switch. Disable API Key turns an API key off until it is enabled again:

```
POST /v1/organizations/api_keys/{api_key_id}/disable
```

Enable API Key turns a disabled API key back on:

```
POST /v1/organizations/api_keys/{api_key_id}/enable
```

She sends the disable request in April, with the key's ID in place of `{api_key_id}`, and the enable request before the lifts open. She avoids the similar-looking `/revoke` endpoint, because Revoke API Key turns a key off for good and can't be undone.